A code reviewer at a laundromat chain rejects a pull request for the machine-fault triage bot. He argues that the setup looks incomplete, since it gives only a label and a model, and asks what else has to be there.

For an agent in Claude Managed Agents (beta), the reusable configuration that sessions reference by ID, nothing else is mandatory. Of nine configuration fields, only `name` and `model` are required. The optional seven are `system` (behavior and persona), `tools`, `mcp_servers`, `skills`, `multiagent` (handing work to other agents), `description` and `metadata`. This Python SDK call, using a configured `client`, therefore has every required field:

```python
agent = client.beta.agents.create(
    name="Fault Triage",
    model="claude-opus-5-6",
)
```

A `system` prompt or `tools` entry would be added because the bot needs it, not because creation demands it.